A channel replacement, triggered in Terraform by changing `slack` on `anthropic_beta_claude_tag_slack_channel`, calls for two preparations before you apply. Open the old channel in claude.ai and review configuration that Terraform doesn't show, its list of plugins being one example. Then export any transcripts you must keep; they refer to the channel by its agent ID. The reason for both steps is that the new channel receives neither that configuration nor the old channel's sessions or memory. The Claude Tag API is in beta and serves only Claude Enterprise organizations.